**Loading skills from S3 into a Bedrock agent's sandbox**

Skills kept in S3 can be mounted read-only into the sandbox of a Claude Managed Agents session on Amazon Bedrock, at every sandbox start. List and read access to the folder must belong to the sandbox's execution role, which differs from the role in `execution_identity`. The account also needs S3 folders and files turned on (ask your AWS contact), or requests naming the entry return a 400 error. In the beta `POST /anthropic/v1/agents` body, use an `s3_mount` entry:

```json
{"skills": [{"type": "s3_mount", "s3_uri": "s3://my-bucket/team/skills/", "region": "us-east-1", "mount_path": "/mnt/team-skills"}]}
```